Keeping sales and marketing content in line with a company's existing brand guidelines takes several moves: loading the guidelines, holding the brand's voice constant while tone adjusts to the situation, validating the result, and explaining the brand decisions behind it. In Claude Cowork, Tribe AI's Brand Voice plugin assigns this job to a skill named brand-voice-enforcement. The plugin is published in the anthropics/knowledge-work-plugins repository on GitHub, under the partner-built folder.